**Claude Code plugins and per-session tokens**

A Claude Code plugin, once enabled, can add tokens to every session. This includes sessions in which the plugin is never used and none of its skills, agents or commands run. The added tokens count against the usage of the person who has the plugin enabled. Plugin authors and maintainers can measure this cost by running `claude plugin details` with the plugin's name in a shell.